**Why a development channel doesn't register under `-p` or the Agent SDK**

A custom Claude Code channel won't register if the development flag is given in a non-interactive run with `-p` or through the Agent SDK. In those modes Claude Code disregards the flag. Channels, currently a research preview, are MCP servers that inject outside events into a session, and loading one that isn't allowlisted depends on a confirmation prompt that has to be shown interactively. The fix is to start an interactive session with the flag, `--dangerously-load-development-channels`:

```bash
claude --dangerously-load-development-channels server:webhook
```